**Permitting every tool of one MCP server at once**

A developer who wants a Claude Agent SDK agent to be allowed all the tools that one Model Context Protocol (MCP) server offers does not need to list them one by one. A single wildcard does it: `mcp__`, then the server's name, then `__*`. That pattern, `mcp__<server-name>__*`, goes in `allowedTools` in TypeScript or `allowed_tools` in Python. For a server named `claude-code-docs`, the TypeScript option looks like this:

```typescript
allowedTools: ["mcp__claude-code-docs__*"]
```